**Should my verifier trust whatever `alg` a Sign in with Claude token declares?**

*I'm writing my own ID token verification. Anthropic uses ES256 or RS256, so can I permanently allow both and follow the header?*

No. Check the header's `alg`, which names the signing algorithm, against your app's configured value: the **ID token signing algorithm** on its **Settings** tab in the Claude Console. Reject any token whose `alg` is different. An app set to ES256, for example, should normally refuse an RS256 token.

The exception is an algorithm switch. A switch takes effect within 2 minutes, and a token might carry either algorithm until then, so accept both ES256 and RS256 during it. Sign in with Claude is in beta, and this behavior can change.